Someone editing slides in PowerPoint on an iPad or an Android device cannot run Anthropic's add-in there. A perpetual or volume license copy of PowerPoint 2016 or 2019 is ruled out as well. A Microsoft 365 subscription alone does not settle the matter, because older builds that fall below the SharedRuntime threshold are also excluded. Together these are the unsupported versions for Claude for PowerPoint.